When a Claude API request with localized web search comes back as a 400 error, an unsupported country code is one possible cause. The API expects the two-letter ISO 3166-1 alpha-2 form, so the United States is written `US`. Time zones are given as IANA IDs like `America/Los_Angeles`. These values go in the `country` and `timezone` fields of the web search tool's `user_location`:

```json
{
  "type": "web_search_20250305",
  "name": "web_search",
  "user_location": {
    "type": "approximate",
    "country": "US",
    "timezone": "America/Los_Angeles"
  }
}
```